Before writing a setup guide for colleagues, a developer at a ticketing startup wants to know which choices on the recurring-job form affect whether the resulting conversations reach her archive tool.

Three choices deserve a note in the guide. Adding a repository, a GitHub event trigger, or an API trigger in the scheduled task form is one way a user creates a Claude Code cloud scheduled task. Her tool relies on the Compliance API's remote session list, available to Claude Enterprise organizations, and that list does not return most runs of Claude Code cloud scheduled tasks. It can still return a run belonging to a project in the new projects experience.

Cloud runs of Cowork scheduled tasks, by contrast, are returned. The guide can warn that a job with a repository or either trigger will mostly be missing from the archive.